# Decision guide: export or copy Claude Desktop on 3P data

Claude Desktop on third-party (3P) stores a user's conversations and settings on the device. Chats, tasks and projects reach a new device in one of two ways: the user exports a zip file and imports it, or an administrator copies the application-data directory and related folders to the same paths. Copying works on devices configured by MDM (directly or through a bootstrap server) or by the Enterprise Admin Console. Either way, both devices must run the same platform: macOS, Windows or Linux. A copy carries more data than an export.

| Situation | Method | Why |
|---|---|---|
| OS user name or home-directory path differs | Export | A copy needs both to match |
| User already works on the new device | Export | An import adds data; a copy replaces it |
| Live artifacts, or comments on designs and slide decks, are needed | Copy | An export omits both |
| Projects and scheduled tasks use many folders | Copy | Each folder is added again after an import |
| On Windows, Code sessions or Code scheduled tasks use a mapped network drive | Copy | An import skips those sessions and tasks |
| Policy forbids saving conversations and files to a zip file | Copy | An export produces a zip file |
| Claude Desktop doesn't open on the old device | Copy | The user can't start an export |
| `allowedOrganizationUuids` is set under `claudeAiImport` | Copy | Import from a file is turned off |
| More than 20 GB or 5,000,000 files | Copy | The export omits some files or stops |

A user moving their own data asks the administrator which method the organization uses. The data remains on the old device, which should be kept until the move is finished.